"Ack-only" describes the success responses of `tasks/update` and `tasks/cancel` in SEP-2663, the Model Context Protocol (MCP) Tasks Extension proposal created 2026-04-27. It does not mean these methods never fail. Servers SHOULD still return errors for clearly invalid requests, such as an unknown `taskId`, for which the JSON-RPC code is `-32602` (Invalid params). The design aims to avoid synchronous reads of task state on the success path, not to hide errors a server can detect at request time. SEP-2663 is Final and historical; the current specification governs.